# Design Note: The HTTP Layer Under an MCP App Server

Adding an MCP App (interactive UI rendered inside a Claude conversation) to the JavaScript quickstart's MCP server does not touch its transport. Everything below `buildServer()`, the function that creates the `McpServer` and registers its tool and resource, stays as it was in the first quickstart. The import block grows by a single line, the helpers from the `1.x` `ext-apps` package:

```js
import { McpServer } from '@modelcontextprotocol/sdk/server/mcp.js';
import { StreamableHTTPServerTransport } from '@modelcontextprotocol/sdk/server/streamableHttp.js';
import { createMcpExpressApp } from '@modelcontextprotocol/sdk/server/express.js';
import { registerAppTool, registerAppResource, RESOURCE_MIME_TYPE } from '@modelcontextprotocol/ext-apps/server';
```

**Stateless requests.** The transport is Streamable HTTP, where each MCP message is POSTed to `/mcp`. Every request calls `buildServer()` anew, and passing `sessionIdGenerator: undefined` means there are no sessions. GET and DELETE on the same path are answered with status 405.

```js
const app = createMcpExpressApp();
app.post('/mcp', async (req, res) => {
  const server = buildServer();
  const transport = new StreamableHTTPServerTransport({ sessionIdGenerator: undefined });
  res.on('close', () => { transport.close(); server.close(); });
  await server.connect(transport);
  await transport.handleRequest(req, res, req.body);
});
```

**The Express app.** `createMcpExpressApp()` returns an app that already parses JSON and includes localhost protection.

**Listening.** The server binds to `127.0.0.1` and takes its port from the `PORT` environment variable, defaulting to 3000:

```js
const PORT = Number(process.env.PORT ?? 3000);
app.listen(PORT, '127.0.0.1', (err) => {
  if (err) { console.error(`failed to listen on ${PORT}: ${err.message}`); process.exit(1); }
  console.log(`quickstart-server listening on http://localhost:${PORT}/mcp`);
});
```

The `err` check is there because Express 5 does not throw when a port is in use; it hands the error to this callback. This local setup is enough to verify that the server advertises the UI, but seeing the UI render requires hosting the server where Claude can reach it.